**New to Claude Code here. I started `claude remote-control`, it asked whether to trust my directory, and I hit Enter without thinking. Now it says Remote Control did not start. Am I locked out?**

You aren't locked out. At the `Trust <directory>?` question, pressing Enter has the same effect as answering `n`: the command prints a `Remote Control did not start` message naming the directory and exits with code 1.

To get the question back, run the command again. `claude rc` is the short alias for `claude remote-control`:

```bash
claude rc
```

Type `y` this time if you do trust the directory. The command asks this question from Claude Code v2.1.284 onward. Versions before that never asked, even in a terminal.